Leila generates agent definitions for school libraries from a form where each librarian types approved websites. Some paste full addresses starting with `https://`, and some leave the box blank, so her script sends `[]`.

Both habits break the rules of the web_search tool config in Claude Managed Agents (beta, header `managed-agents-2026-04-01`). Every entry in `allowed_domains` or `blocked_domains` is a plain hostname like `docs.example.com`, with no scheme and no port, although an optional path suffix is accepted. A list holds at most 64 entries. An empty list is rejected, so for a blank box her script should omit the field. After cleanup, the entry in `configs` of `agent_toolset_20260401` looks like this:

```json
{
  "name": "web_search",
  "allowed_domains": ["docs.example.com", "example.org/kids"]
}
```

Two cautions apply when she builds the `POST /v1/agents` body. The two fields cannot be combined, and web_fetch's domain lists are stricter: they accept no path.